A coding job that never needs the web should run with both web tools off. For a Claude Managed Agents agent built in Python, you do that by naming `web_fetch` and `web_search` with `"enabled": False` inside `configs` on the `agent_toolset_20260401` entry. The approval rule for the built-in tools is placed elsewhere in that entry, as `permission_policy` within `default_config`. If `auto` pauses a call during an unattended run, reply with `deny`.

```python
agent = client.beta.agents.create(
    name="Code Reviewer",
    model="claude-opus-5-6",
    tools=[{
        "type": "agent_toolset_20260401",
        "default_config": {"permission_policy": {"type": "auto"}},
        "configs": [
            {"name": "web_fetch", "enabled": False},
            {"name": "web_search", "enabled": False},
        ],
    }],
)
```